Does automatic server-side summarization in the Claude Messages API qualify for zero data retention (ZDR)? It does, although not without limits, because Covered Models are subject to restrictions. That status, "eligible" with the Covered Models caveat, belongs to threshold compaction, the beta feature that replaces older context with a summary once a conversation's input tokens hit the configured trigger.